Lucia builds a video-export tool for a Model Context Protocol (MCP) server. The tool cannot begin until the user picks an output format, and after that it runs for a long time. She currently saves a job record before asking, so users who never reply leave stored records behind.

Multi Round-Trip Requests (MCP proposal SEP-2322, Final, created 2026-02-03) lets her combine its two workflows. The ephemeral workflow accumulates no state on the server, while the persistent one uses Tasks and stores state. Her tool can start ephemerally by replying with `inputRequests` for the format, then create a task once the answer arrives in `inputResponses`. The server stores nothing until it has the information needed to start processing.

The switch works in one direction only: after returning a task, the tool cannot go back. For authoritative requirements, the current MCP specification takes precedence over the proposal.